**Claude Code vs. Computer Use: does "Building with the Claude API" cover either one, and what's the difference?**

Both appear in the part of this Claude Academy course called "Anthropic apps - Claude Code and computer use". They serve different needs. Claude Code accelerates development workflows and handles automated development tasks. Computer Use automates interactions with a user interface (UI). If your goal is faster software development, Claude Code is the relevant tool, and if your goal is UI automation, it is Computer Use. The same part of the course includes integration patterns for the Model Context Protocol (MCP). The course page states that the course is retiring soon.